**Q: I'm adding a handler for stop reasons in my Claude Managed Agents app. What should the `budget_reached` branch do?**

Treat it as a pause that waits for a decision about money. The `budget_reached` stop reason arrived on August 7, 2026, with session budgets, which are hard caps on a session's spend priced at public list rates. It means the session hit its cap and paused instead of starting new model requests.

Your handler has two ways to continue the work: change the budget or remove it. Either action resumes the session. If you change the amount in code, remember that it is expressed in cents, so "500" is $5. If the spend shouldn't grow, leave the budget alone and the session stays paused.